Keeping one legal matter's files apart from another's is the rule unless `Cross-matter context` is set to `on`. With workspaces turned on, Claude loads the current matter's `matter.md` for context and overrides and saves outputs under `~/.claude/plugins/config/claude-for-legal/product-legal/matters/<matter-slug>/`. If nothing is active, it asks the user to run `/product-legal:matter-workspace switch <slug>` or answer `practice-level`. In-house users have the feature off by default and work from practice-level context. These matter workspace rules appear in launch-review, a skill of Anthropic's product-legal plugin in the claude-for-legal repository.